**A preference that didn't carry over to PowerPoint or the second laptop**

On his Mac, a consultant told the Claude add-in in Excel to stop marking new files so that the pane opens with them. Later he noticed that PowerPoint still did it, and so did Excel on his travel laptop.

Claude for M365 keeps the **In files where you've opened Claude** setting, found under **Auto-open Claude**, in local storage together with its other settings. It therefore applies only within the storage that the add-in is using, and it doesn't follow him to a different device or browser. A single device can also hold different values: macOS gives every Office app its own storage, and on Windows two Office apps can have separate storage.

To get the same behavior everywhere, he opens the add-in's settings in PowerPoint on the Mac and changes the switch there, then repeats this on the travel laptop.